**Worked example: correcting a draft volume graph before it uploads**

Suppose Claude, using the claude-tag-oncall plugin, has drafted a volume graph, which is a plot of the metric that an incident moved. The draft says "−12%", quotes an absolute drop, and shows an unmeasured guess at normal traffic as a single value. The plugin's charts reference, `references/charts.md`, calls for these corrections.

**The percentage has no denominator.** Every percentage must be attributed to its denominator in the same sentence. The test is "−12% *of what*".

**The absolute has no load context.** Most metrics follow the daily cycle, so the same absolute delta at midnight and at peak are different claims. The text must give the load behind the number.

**The comparator overstates what is known.** The graph needs either a dashed grey overlay of the same weekday from a pre-incident reference week, or a counterfactual band ("what it would have been") where one can be computed. This band cannot be measured, so it gets a conservative floor labelled "at least". A point estimate must never be presented as a measurement.

**Nothing has been re-derived yet.** Before the upload, Claude runs an adversarial re-derivation, working from the raw rows and not from the chart. The pass covers every headline number, the two-way match between coloured intervals or gaps and stated problems, the sum of the breakdown, the use of one timezone throughout, and whether the picture entails the caption's takeaway.

Once the pass is done, Claude states that it ran in the message, where the skill's format has room for it. That statement never goes on the chart.